**Is Moni a shopping assistant for Lotte Homeshopping's customers? That's what the name made me think.**

Moni serves partner suppliers, the companies whose products Lotte Homeshopping sells. It is the Korean home shopping operator's AI assistant, powered by Claude through Sendbird, and it provides 24/7 support. Anthropic's "The Enterprise AI Transformation Guide for Retail" says Moni handles quality assurance (QA) inquiries, validates test documentation, guides partners through regulatory requirements and provides consistent responses across all interactions. Partners get immediate assistance on compliance questions and documentation requirements without waiting for business hours or navigating complex internal processes.